Eval health checklist items serve two jobs in Claude API evaluation work. For a new eval, each item is a construction requirement: the runner, the grader and the case set should satisfy it by default, without waiting for someone to flag a gap. For an eval that already exists, the checklist is a verification pass, run before anything is built on top of that eval.